**`BetaUserProfileEnrollEndUserAction`**

`BetaUserProfileEnrollEndUserAction` is an object in the Claude API's beta user profiles. It means that the end-user whom the profile represents enrolls in a program. The object carries this `type` field:

```
type: "enroll_end_user"
```

It appears in the Action URLs reference under `BetaUserProfileAction`, the type for the action taken by whoever opens an action URL. An action URL is a link that leads a profile's end customer to the Verification Portal.